Memory import and export in Claude moves your memory between Claude and other AI providers in either direction. An import brings memories that another AI provider holds about you into Claude. An export copies your Claude memory out, either as a backup or for migration to another service. Imports are available on the Free, Pro, Max, Ultra, Team, and Enterprise plans on the web and Claude Desktop. They are experimental, so Claude may not always incorporate imported memories successfully.